# What organization sync expects of a marketplace repository

Organization sync is the claude.ai feature that distributes an organization's own plugins from a Git repository added under **Plugins & skills** or **Plugins** in **Organization settings**. The repository has to be a *plugin marketplace*. What makes it one is the file `.claude-plugin/marketplace.json`, which names the plugins and gives the location of each. That location is the plugin's *source*.

On a Team or Enterprise plan, the sync applies rules at two levels. The first concerns the marketplace repository: on github.com and gitlab.com, its visibility must be private or internal. A public repository on either host can't serve as the synced marketplace.

The second level concerns each source. Four forms are accepted: the types `github`, `url`, and `git-subdir`, and a relative path that starts with `./`. Listing a plugin by bare name under `metadata.pluginRoot` counts as an unsupported source and is rejected. The remedy is to spell out the path, as in `./plugins/deploy-tools`.

Sources are also checked for host and visibility. A private source is allowed only in specific cases. One of them covers organizations with their own GitHub Enterprise host, where a private source is accepted if the GitHub Enterprise App is installed on that repository. The others cover certain github.com and GitLab sources tied to the marketplace repository's owner or host.

Any source outside those cases must be a public repository on github.com, gitlab.com, or bitbucket.org, and organization sync retrieves it without credentials. Visibility therefore differs between the levels: the marketplace repository on github.com or gitlab.com can't be public, while a plugin it lists can be. Sources on hosts that the rules don't cover are rejected.